**Total beginner question: Claude Tag's repository errors talk about an "added" entry. Added compared with what?**

Compared with a current read of the Bundle. An entry counts as added when a current read doesn't show it in the same list that you're sending it in. A Bundle has a write access list, `repositories`, and a read-only list, `read_only_repositories`, so "the same list" matters.

Repository errors, such as `repository_not_available`, come from requests that contain an added entry, and they all have status `400`. When you get one, read the Bundle's repositories again and compare each list with what you sent. The entries that appear only in your version of a list are the added ones. The Claude Tag API is in beta and limited to Claude Enterprise organizations.